**Auth for the Claude API is sorted. I was going to make up a few test tickets and skip getting a login for our help desk tool. Fine for a ticket router?**

That plan misses two prerequisites. Testing calls for a sample set of historical support tickets, so pull those from your own past traffic. You should also have access to the ticketing system that your team already uses, and be familiar with it, since both are expected. One more item completes the list beyond the credential: the Anthropic SDK needs to be installed. With the SDK, the historical sample, and access to a system you know, the setup for Claude ticket routing is covered.